**Q: I saved `values.yaml` with both egress edits for our forward proxy, so I ticked off the ticket. Did I skip anything? It's a running Claude Enterprise MCP tunnel on Helm.**

A: One step remains: apply the change to the running tunnel stack. Finishing the egress policy has three steps, and editing the file covers only the first two:

1. Set `networkPolicy.egress.anthropic` to the forward proxy's IP ranges and port.
2. Remove only the forward proxy from `networkPolicy.egress.mcpServers`.
3. Apply the change to the running stack.

Confirm the order before you apply. All three steps come after the tunnel client's `doctor` check has passed on each pod, showing that it uses the forward proxy. The change removes the pods' direct route to Anthropic.